# `aws` commands on the host share the sign-in profile

When Claude runs an `aws` command on the host of a Claude Desktop SSH remote session on Amazon Bedrock, the command doesn't get separate credentials. It uses the profile that the Claude Code engine signs in with. For that reason, an administrator setting up host-profile sign-in (Claude Desktop 7.37095.0 or later, Linux or macOS host) gives the host's named AWS profile access to Amazon Bedrock and to nothing else.